Months ago, Wen bought $40 USD of credits in the Claude Console for a crossword clue generator, and most of it remains. He now wants to link his Claude Max plan to that organization, but he worries that requests will eat the credits he paid for while the plan's monthly credits expire unused. His workaround is a second organization that keeps the two balances apart.

No second organization is needed. When a Console organization holds both kinds, the API credits included with a Claude Max, Ultra, or Team plan are spent first, and purchased credits after that. Wen's generator draws down the $100 USD monthly Max credit before it touches his purchased balance.

He can link the existing organization and leave his Claude API calls unchanged. This order uses the included credits early, which matters because they expire each billing cycle (monthly on annual plans) without rolling over.